**Installing Claude Code plugins from a custom npm registry or at a pinned version**

A team that needed to install a Claude Code plugin from its own npm registry, or to hold a plugin at one specific version, got both abilities for npm sources in Claude Code 2.1.51 on February 24, 2026. Git operations for the plugin marketplace were given more time in that release too, with the default timeout moving to 120s from the earlier 30s. To configure a different timeout, 2.1.51 supplied `CLAUDE_CODE_PLUGIN_GIT_TIMEOUT_MS`.